**Fingerprint comparison after adding an MCP tunnel CA**

The fingerprint comparison is the step that follows an Owner adding your certificate authority (CA) to a Claude Enterprise MCP tunnel. The Owner copies the full fingerprint from the row just added on the tunnel's page, and you compare it with the SHA-256 fingerprint printed locally from `ca.crt`. On a mismatch, the Owner revokes only the new row and adds the file again. Other rows are left alone, because revoking a CA in use makes requests fail.